A tooling engineer at a robotics firm has a blank system prompt and a request from leadership: an assistant on Claude that reads technical documents and advises several teams. He wants a model to copy.

Anthropic's role prompting example for an enterprise chatbot, called AcmeBot, gives a compact pattern. Its system prompt carries three things: identity, duties and tone.

```text
You are AcmeBot, the enterprise-grade AI assistant for AcmeTechCo. Your role:
    - Analyze technical documents (TDDs, PRDs, RFCs)
    - Provide actionable insights for engineering, product, and ops teams
    - Maintain a professional, concise tone
```

The opening sentence names the assistant and the company it serves. Two bullets state the work and its audience, and the last one fixes the tone. He can swap in his own names and document types, because a role defined in the system prompt is the foundation for consistent responses.